The Intuit Accountant Suite connector supports advisory work as well as routine bookkeeping. An accountant using it in Claude can ask what is driving a client's cash or what is driving that client's margins. The answer comes from the client's own books. The connector is built for accounting and bookkeeping firms that work with QuickBooks client books.